**If the session ends mid-review**

A session can end while a stronger model is still reviewing a Claude coding agent's finished work, and only a result that was written, saved or committed will persist. For that reason the executor model is told to make its deliverable durable before asking for the completion review. That review is one of two minimum consultations on tasks longer than a few steps, the other coming before an approach is chosen. Short reactive tasks can skip repeats, as the first consultation adds the most. This guidance is Anthropic's suggested timing block for the beta advisor tool.